Schema validation becomes the application's job for one group of customers migrating from Claude Opus 5.5 to Claude Fable 5.2: organizations that use customer-managed encryption keys. Their Claude Opus 5.5 requests may lean on the API for schema-valid results, but that capability isn't offered to them on Claude Fable 5.2 or on Claude Mythos 5.2. They strip `strict: true` and `output_config.format` from each migrated request and check results in code. The unavailable feature is structured outputs.